**Q: Competitor categories in asset-comps: what are the allowed values?**

There are six. During enumeration, the asset-comps skill in Anthropic's anthropics/life-sciences repository has Claude give each competitor of the subject drug one of these category values:

- `same_target`
- `target_specific_soc`
- `baseline_soc`
- `adjacent_mechanism`
- `other_pipeline`
- `withdrawn_failed`

SOC stands for standard of care. The skill describes target-specific SOC as marketed competitors with the same mechanism as the subject asset, and baseline SOC as treatments the subject asset would be added to or used after, plus approved drugs now little used. Programs that were withdrawn, discontinued or failed go under `withdrawn_failed`. The category is separate from the threat level of 1 to 4 that each competitor also receives.